"Still waiting for available capacity — your request is queued and will start automatically" is a Claude Tag message posted in a Slack thread. It means the session for the request was created and is still waiting for compute to run it. Anyone with more to add should reply in that same thread, where replies are picked up automatically. Starting a new thread doesn't help, because it only queues a second session behind the first. The advice applies to Anthropic-hosted and self-hosted environments alike.